# Design note: requesting the `custom_connection` form for a per-customer Claude connector

**Situation.** Each customer of our remote MCP server has its own URL, so our Claude directory listing uses the URL pattern `^https://[a-z0-9-]+\.mcp\.example\.com/mcp$`. Customers' authorization servers support neither a Client ID Metadata Document (CIMD) nor Dynamic Client Registration (DCR), which are preferred for URL patterns. That leaves `custom_connection`, where customers enter OAuth credentials at connection time.

**Fields.** Claude shows a form when a user adds the connector. Because the listing has a pattern, the form includes **Server URL**, and Claude accepts the entry only when it matches. For **OAuth client ID** and **OAuth client secret**, we choose which to ask for and whether each is required or optional. We will ask for both and require both.

**Help pages.** The form links to two pages that we write. The first tells customers where to find their server URL. The second covers credentials, and it must explain how to create an OAuth client for Claude in our product and how to register `https://claude.ai/api/mcp/auth_callback` as the redirect URI.

**Request.** Using the flow starts with an email to `mcp-review@anthropic.com` listing the fields, whether each is required, and the page each links to:

```text
To: mcp-review@anthropic.com

Please set up custom_connection for our listing.
Server URL: required, links to https://example.com/help/server-url
OAuth client ID: required, links to https://example.com/help/claude-oauth
OAuth client secret: required, links to https://example.com/help/claude-oauth
```